**Investigating what a Safety Case is about**

When Anthropic opens a Safety Case for your organization, your team investigates by reading the messages that were flagged. The case object points to those messages by ID, so the work has two steps: get the case, then retrieve each flagged message individually. In the beta Safety Cases API, which belongs to Anthropic's Compliance API, the list of messages is the case's `transcripts` array, and the value that you send to read one, such as `msg_01XFDUDYJgAACzvnptvVoYEL`, is the entry's `item_id`.